With **Import cookies from other browsers** turned off for a Claude Team or Enterprise organization, users don't see any option to import cookies into the built-in browser, and the Claude desktop app refuses an import. They can still sign in to sites directly. Cookies and site data imported earlier stay until the user clears their browsing data or they expire.